Testing what happened to a batched request and getting hold of its data take one step in the Anthropic C# SDK. For a result `item` from the Claude Message Batches API, a method placed in an `if` condition decides the branch and hands over an object through an `out` variable. The object for a failure exposes the error type as `Error.Error.Type.Raw()`, and the object for a success exposes the response as `Message`. Those methods are `TryPickErrored` and `TryPickSucceeded`:

```csharp
if (item.Result.TryPickErrored(out var failed))
    Console.WriteLine(failed.Error.Error.Type.Raw());
else if (item.Result.TryPickSucceeded(out var ok))
    Handle(ok.Message); // Handle is your own method
```